**anthropics/courses: suggested order**

The anthropics/courses repository on GitHub numbers its five courses, and Anthropic suggests completing them in this sequence:

1. Anthropic API fundamentals
2. Prompt engineering interactive tutorial
3. Real world prompting
4. Prompt evaluations
5. Tool use

The README presents this order as a suggestion. It opens with the essentials of the Claude SDK and closes with implementing tool use in workflows with Claude.